Tomás maintains a shared HTTP wrapper for his logistics team's calls to the Claude API. A colleague wants a new method that kicks off a background reorganization of a memory store based on past sessions, and Tomás needs to know whether the wrapper's usual headers are enough.

The method will call Create a Dream, `POST /v1/dreams`, which starts that asynchronous job (a dream). Because this endpoint is in beta, every request must send the value `dreaming-2026-04-21` in the `anthropic-beta` header, so the wrapper has to add it. Two other headers are accepted but optional: `anthropic-version` and `anthropic-workspace-id`. A curl call might carry these header lines:

```bash
-H 'Content-Type: application/json' \
-H 'anthropic-version: 2026-10-21' \
-H 'anthropic-beta: dreaming-2026-04-21' \
-H "Authorization: Bearer $ANTHROPIC_API_KEY"
```

The Dreams API is also in research preview, so its request and response shapes may change.